An app that calls Claude Fable 5.1, Claude Mythos 5.1, Claude Fable 5, Claude Mythos 5, Claude Opus 5.5, Claude Opus 5, Claude Sonnet 5.5 or Claude Haiku 5.5 through the Messages API can receive an HTTP 200 response with no answer or only part of one, because a safety check declined the request. These eight models make up the availability list for classifier refusals on Amazon Bedrock. The bedrock-runtime variant of Amazon Bedrock is a separate platform entry with its own list.